`stopping` is the work item state to watch when you upgrade a self-hosted Claude Managed Agents deployment that has outside workers. Those are workers that run outside the sandbox chart on Kubernetes, or outside the stack on Docker Compose. Stop each of their sessions gracefully, and address the stop requests to your own server rather than to `api.anthropic.com`. Move on to the next step only when no work item remains in `stopping`.